# Troubleshooting: behavior that changed after upgrading to Claude Code 2.1.259 or 2.1.260

Run `claude --version` first, then find the matching symptom.

**Symptom: an MCP server that our allowlist blocked is loading.**
Cause: Claude Code 2.1.259 (September 2, 2026) changed `allowedMcpServers` to govern only the MCP servers that users add. A literal server in `managed-mcp.json` that the allowlist used to filter out loads on upgrade.
Fix: use `deniedMcpServers` to keep that server off.

**Symptom: `npm run build` is denied in every permission mode, or `cd … && grep` prompts even in auto mode.**
Cause: version 2.1.259 applied `Read()` deny rules to Bash arguments. A deny rule such as this one blocked the build command:

```text
Read(./**/build/**)
```

Fix: upgrade. Claude Code 2.1.260 (September 3, 2026) reverted that change, so the deny rule itself does not need to be removed.

**Symptom: `--chrome` and `/chrome` do not work, and the browser tools are missing.**
Cause: version 2.1.260 changed Claude in Chrome to follow the organization's Claude in Chrome admin setting. When an admin turns that setting off, the flag, the command and the browser tools are all unavailable.
Fix: ask an organization admin about the setting.

**Symptom: a background command started by a subagent is still running after more than an hour.**
Cause: this is expected behavior on 2.1.260. The release removed the one-hour time limit on background commands that subagents start. They run until they exit or are stopped, as in the main session.
Fix: stop the command when it is no longer needed, since the one-hour limit will not end it.